**Our research channel hits lots of different sites, and adding domains one at a time is getting old. Can I give Claude Tag wide-open network access there?**

Yes, by changing the environment that its sessions run on. Pin an organization-scoped environment whose network access level is Full access. You do this in the **Environment** setting on the **Advanced** tab, which is available on the channel's page, the workspace's page, or the **Slack** page in Claude Tag's admin settings. For one research channel, use the channel's page. Afterward, start a new thread and retry the fetch that failed to confirm it succeeds. For commands Claude runs in the sandbox, a blocked domain can still refuse a request to a host that's otherwise allowed.